Upgrading a project's dependencies takes a terminal coding agent dozens of tool calls: read a file, run tests, edit, repeat. The agent runs on the Claude API and prints only `text` blocks. Between commands the terminal shows nothing, and programmers cancel runs that were going fine.

The missing commentary may be in the response in another form. Some Claude models write progress updates, which are notes between tool calls. On the models that write them, these notes come back as thinking blocks, and those blocks are empty by default. An agent left on the default therefore has nothing to display.

The fix is to show progress updates, so that users see those notes as the agent moves between tool calls. This applies only to models that write progress updates.